# Support, sales, or account team: whom to contact about HIPAA readiness on the Claude API

HIPAA readiness, which allows protected health information (PHI) on eligible Claude API features under a Business Associate Agreement (BAA), can be enabled by eligible organizations from the **HIPAA compliance** card in the Claude Console. When that route stalls, the right next step depends on the situation.

**The card shows, but Enable is disabled.** An organization admin should contact Anthropic support (`support.claude.com`) or the account team. Support tickets are among the fields that the BAA does not expect to contain PHI, along with workspace names, billing data, and user names, emails and phone numbers, so the ticket should describe the problem without patient details.

**The card is hidden because of a no-PHI confirmation.** If the company told Anthropic that this organization doesn't process PHI in order to get Enterprise Frontier Safeguards (EFS), Anthropic holds a record of that statement. The organization can't turn on HIPAA readiness in the Console or through a negotiated BAA. The remedy is a separate organization for PHI workloads.

**The card is invisible to an admin for some other reason.** The Anthropic sales team (`claude.com/contact-sales`) handles this case. Anthropic executes the BAA and enables HIPAA readiness for the organization.

**The standard BAA doesn't fit.** The Console path uses Anthropic's standard agreement. An organization that requires negotiated terms works with its account team or contacts sales.

**The organization has a zero data retention (ZDR) arrangement.** Self-serve HIPAA configuration is unavailable here. Anthropic's HIPAA Implementation Guide covers how the BAA applies to an organization with ZDR.

**The person looking isn't an admin.** Someone in an eligible organization who can't open the page or find the option should ask an organization admin to complete the steps.